A wine-pairing app for restaurants throws away its saved token at the first 400 error and regenerates the whole menu commentary with `claude-opus-5-5`. In two cases that is unnecessary.

The token belongs to Resumable Messages, the Claude API beta (header `resumption-2026-10-08`) for continuing an unfinished turn. Check `error.details.error_code` before discarding it.

`resumption_token_invalid` means that the token is malformed or wasn't issued by Anthropic. The fix is to send the token unchanged, as it was received.

`resumption_request_changed` points at the request. A field, a beta header, the user profile or a block differs from what the token allows, or `max_tokens` is too low. Even a different key order can count as a difference. Correct whatever differs, then send the request with the same token.